Voice recordings shared with Anthropic from Claude for iOS and Android (Free, Pro, Max, and Ultra plans) are encrypted while they travel from the Claude app to Anthropic's servers. Once saved, each recording and its transcript is encrypted with its own key. Access is denied by default. Only approved people and systems can open a recording, and each access is logged.